**Q: Someone told me Minutes Conversation Memory has its own chat window and that searching from it is read-only. True?**

A: That's accurate. Minutes Conversation Memory, the local conversation-memory plugin in the Claude marketplace, includes a native chat panel for recalling meetings. Its listing describes the panel's search as read-only and policy-bound, so the search reads your meetings without changing them and stays within policy. The panel recalls policy-authorized meetings, which means policy determines what it can draw on. It also supports token streaming, in which a reply appears progressively as it is generated.